**`messages.thread(...)` in Ruby, `messages->thread(...)` in PHP**

`client.beta.messages.thread(...)` in Ruby (2.2.0 or later) and `$client->beta->messages->thread(...)` in PHP (1.2.0 or later) create Anthropic's SDK helper for message threads, the beta feature that stores a Messages API conversation server-side. The constructors share a name, but the methods that send a turn do not: Ruby has `send_message` and PHP has `send`.

```ruby
thread = client.beta.messages.thread(...)
thread.send_message({...})
```

```php
$thread = $client->beta->messages->thread(...);
$thread->send([...]);
```